Asked about New York City weather with web search enabled, Claude Opus 5.6 streamed one example Messages API response in four stages: it said it would check, issued the search, received the results, and wrote the answer. As content blocks, those stages are `text` at index 0, `server_tool_use` at index 1, `web_search_tool_result` at index 2, and `text` again from index 3. The last block in that response closed at index 17.